**I'm writing a deployment checklist for running Managed Agents sessions on our own machines. A colleague said self-hosting has its own separate opt-in flag, something with "self-hosted" in the name. What should I write down?**

Write down `managed-agents-2026-04-01`. It's the only beta header listed as required for deploying self-hosted workers in Claude Managed Agents, and its name refers to Managed Agents, with no "self-hosted" in it. A beta header is how you opt in to features that aren't yet part of the standard API. The requirement doesn't depend on your deployment pattern: an always-on worker that polls the queue continuously and a webhook-triggered worker that wakes on `session.status_run_started` both fall under it. Self-hosted workers are in beta on the Claude API and Claude Platform on AWS.